A community forum sends its backlog of posts to Claude for moderation as background jobs. After the developer greatly increases the volume and checks progress more aggressively, calls begin hitting limits and more posts come back expired and unreviewed.

Two things govern pace in the Message Batches API, Claude Platform's feature for processing many Messages API requests asynchronously. Rate limits apply both to Batches API HTTP requests and to the number of requests within a batch waiting to be processed. Separately, processing might be slowed down based on current demand and the forum's own request volume. When that happens, more requests might expire after 24 hours.

The developer should keep HTTP calls and waiting requests within the Message Batches API rate limits, and make the moderation pipeline notice posts whose requests expired.